**Q: My understanding is that every Zoom Contact Center endpoint for listing recordings is admin-only. Correct?**

Only for two of the four. The granular OAuth scopes reference in the partner-built Zoom plugin for Claude (in Anthropic's knowledge-work-plugins repository) splits them this way.

List recordings and List engagement recordings show a single scope, `contact_center:read:list_recordings:admin`.

List a user's recordings and List queue recordings show two scopes each: `contact_center:read:list_recordings:admin` and `contact_center:read:list_recordings`, the second being the non-admin form without the `:admin` suffix.

So the user-level and queue-level listings are the ones where a non-admin scope appears, while the general listing and the engagement listing carry only the admin version.